**Q: I've written plenty of streaming clients, so I assume my Zoom RTMS client pings the server and waits for a pong. Is that how the keep-alive works?**

No, the direction is reversed. In Zoom RTMS the server starts the heartbeat. It sends message type 12, `KEEP_ALIVE_REQ`, which is the ping, and your client answers with type 13, `KEEP_ALIVE_RESP`, which is the pong.

The RTMS data-types reference in the partner-built Zoom plugin for Claude lists both under the `RTMS_MESSAGE_TYPE` enum: 12 is marked server to client ("Heartbeat ping"), and 13 is marked client to server ("Heartbeat pong"). Your client's part is therefore to recognize an incoming 12 and send back a 13.